**Advisor tool: fit and weak point**

The advisor tool lets a cheaper driver model, the model that runs the workload, make a consult when a case is hard. On the Claude API it fits traffic that is mostly routine with a few difficult cases mixed in. Its weak point is gating, meaning the decision of when to consult. Without a cheap signal to make that decision, the driver has to recognize the hard cases on its own, and that situation calls for caution.